Daniel is an internal auditor at a company on the Claude Enterprise plan. He reviews AI use by exporting records by hand every so often, and what he reads is already old when he opens it.

The Compliance API, which Anthropic introduced on August 20, 2025, is aimed at this gap. It gives Enterprise organizations real-time programmatic access to Claude usage data and customer content, meaning that software can retrieve the data directly. Anthropic's stated purpose is better observability, auditing and governance, and it presents the API as a replacement for manual exports and periodic reviews. To learn more about the Compliance API, Anthropic directs organizations to contact its sales team, which is Daniel's next step.